An open-source maintainer wants to ask her repository agent for a README summary from a shell script. Her first attempt was hand-written JSON full of escaped quotes, and it was hard to read and edit.

With Anthropic's `ant` CLI, the request body can arrive as YAML on standard input. To message a Claude Managed Agents (beta) session, meaning a running agent task whose ID is in `$SID`, she passes a heredoc to `ant beta:sessions:events send`:

```sh
ant beta:sessions:events send --session-id "$SID" <<'YAML'
events:
  - type: user.message
    content:
      - type: text
        text: Summarize the repo README
YAML
```

The body is an `events:` list. Its item has `type: user.message` and a `content:` list, whose entry has `type: text` and the message under `text:`. The session ID stays on the command line as `--session-id`, while the YAML carries the event.